# Decision guide: call tree or code diff in html-plan

When a plan built with the html-plan plugin (Anthropic's claude-plugins-community repository) has to show a change, two blocks are candidates: `doc-calls` and `doc-code`.

**Is the point which functions call which?** Use `doc-calls`, which lists one call per line. Put a mark in column 0: `~` for a changed entrypoint, `+` for a new call, `-` for a removed call, `?` for a proposed one (rendered dashed), or a space for context. Entrypoints start their text at column 2, marked or unmarked, and each nested level is indented 2 more spaces. Separate entrypoints with a blank line.

**Is the added call's target new as well?** Wrap it in `**bold**` to flag a new symbol. Leave it plain when the `+` row simply calls something existing. Finish the line with `@ path:line` and, where useful, `-- one clause`:

```
-   legacyQueue(message)                       @ web/src/composer/queue.ts:30   -- no longer used
```

**Is the point the exact lines edited in an existing file?** Use `doc-code` with `diff` and `file="path"`, pasting unified-diff lines. Number the gutter with `start="N"` or an `@@ -a,b +c,d @@` header. Keep to one file per block and never drop lines from inside a hunk. Skip the word "sketch", since a diff counts as a proposal already.

**Does one line need explaining?** Add a `doc-pin`. Its `line="N"` refers to the number visible in the gutter, and `old="N"` targets a removed line. Choose `tone="info|warn|risk|ok"` and say in a clause what the line is.

```html
<doc-pin line="27" tone="warn" title="Throws on a refused address">The worker must catch this.</doc-pin>
```

**How should it display?** Aim for 10 to 25 lines. `hl="4-5,9"` highlights lines, `wrap` soft-wraps long ones, `caption` puts a line under the header, and `collapsed` begins closed.